**Does a key in the default workspace report a workspace ID?**

Yes, on Claude API version `2026-10-21`. The Admin API treats the default workspace like any other here and gives its real ID at `scope.workspace_id` on the key. The only keys with no workspace ID at all are those scoped to the organization as a whole. For these, `scope` equals `{"type": "organization"}`, and code that looks for `workspace_id` inside it finds nothing, so that case needs its own branch.